`sandbox.network.strictAllowlist` makes Claude Code's Bash sandbox refuse hosts you haven't allowed, with no prompt. A host is a website or server. Set the key to `true` in `~/.claude/settings.json`:

```json
{
  "sandbox": {
    "network": {
      "strictAllowlist": true
    }
  }
}
```

By default, your permission mode decides what happens with hosts you haven't allowed. A sandboxed command can therefore reach the network even if you have allowed no hosts at all.